A wine shop's catalog assistant calls a tool to look up bottles. Its developer never parsed the tool arguments properly: the code slices the raw text between quote marks. That worked on Claude Opus 4.5, but on Claude Opus 5.6 searches for names with accents or slashes sometimes find nothing.

Claude Opus 5.6 might escape Unicode characters or forward slashes differently than Claude Opus 4.5 and Claude Opus 4.1 did. These two JSON objects, for instance, hold the same value but differ as raw text:

```json
{ "name": "Rosé red/white blend" }
```

```json
{ "name": "Ros\u00e9 red\/white blend" }
```

Read a tool call's `input` with a standard JSON parser, which decodes both forms to the same string, and remove the hand-written slicing. In the C# and Go SDKs the field is named `Input`.